A retailer's database administrator must move two million customer rows into Salesforce during a migration. Collection calls to `/composite/sobjects` carry at most 200 records each, which is far below her volume. The salesforce-api skill in Anthropic's claude-tag-plugins repository describes Salesforce Bulk API 2.0 as the tool for loading or exporting tens of thousands to millions of rows.

Bulk API 2.0 is asynchronous, so the first request doesn't return the outcome. Her script creates a job, then uploads data or waits, polls for status, and finally downloads the results. For a load, the job is created with `POST /jobs/ingest` and she uploads CSV. For an export, it is created with `POST /jobs/query`, and she waits until the results can be downloaded as CSV. Either way the script needs a polling step, using `GET /jobs/ingest/{jobId}` or `GET /jobs/query/{jobId}`.